A technical writer building a glossary has files developers edit, files a compiler produces, and a popular programming interface that no committee ever approved. She needs the license's own words for each. The GNU General Public License version 3, reproduced for FFmpeg 7.0.2 in the third-party notices of the GitHub repository anthropics/skills, supplies them.

"Source code" means "the preferred form of the work for making modifications to it." "Object code" means any non-source form of a work, so the definition rests on contrast with the form preferred for editing.

A "Standard Interface" qualifies in either of two ways. It can be an official standard defined by a recognized standards body. Or, for interfaces specified for a particular programming language, it can be one widely used among developers working in that language. Her popular interface could meet the second test without any standards body's approval.